The last cacheable block of a Claude API request can receive its prompt cache marker without the developer locating that block. This helps when Go code would rather not attach a marker to a particular block by hand. The Claude Go SDK offers it as a top-level `CacheControl` field on `MessageNewParams`, which auto-places the marker.

```go
resp, err := client.Messages.New(context.Background(), anthropic.MessageNewParams{
    Model:        "claude-opus-5-6",
    MaxTokens:    16000,
    CacheControl: anthropic.NewCacheControlEphemeralParam(), // auto-placed
    Messages: []anthropic.MessageParam{
        anthropic.NewUserMessage(anthropic.NewTextBlock(question)),
    },
})
```